Every time someone edits Claude's settings in a Slack channel, a podcast network's production tool discards its saved identifier for that channel and fetches it again, just in case. That precaution is aimed at the wrong trigger.

In the Claude Tag API (beta, for Claude Enterprise organizations only), a channel carries a `slch_` ID and a workspace carries a `slws_` ID once Claude Tag holds a settings record for it. Exactly two events change such an ID. The first is removal: the channel or workspace is removed and then set up again. The second is replacement: someone sets a channel up again in claude.ai while read-only mode is off, which can replace its record.

After either event, the old ID returns `404`. The tool can keep its saved ID through ordinary edits and, when a `404` arrives, repeat the lookup using Slack's own IDs.